**Q: PHP tool runner: can I see or swap the error text before it lands in the conversation?**

Not through the automatic path. The tool runner in the Claude PHP SDK, a beta helper that executes tools and manages the conversation, does not currently expose tool results ahead of appending them. When a tool's `run` closure throws, the runner catches the exception and sends it to Claude as a tool result with `is_error: true`, with no step where your code can look first.

To inspect the error content or replace it, switch to the manual `pushMessages()` pattern, the same one used for modifying tool results in PHP. If all you need is a record of why the tool failed, catch and log the exception inside the closure, since the PHP SDK doesn't log failed tools.